**My custom status line in Claude Code vanished completely. What shuts it off?**

Two conditions switch off both the `statusLine` setting and the `fileSuggestion` setting (your custom file suggestion command) entirely. One is an administrator setting `disableAllHooks` in managed settings, the settings your organization deploys. The other is an untrusted folder: Claude Code applies the same workspace trust rule it uses for hooks defined in settings files, so in a folder that fails that rule, neither setting runs.

Order matters here. Claude Code makes this "off entirely" decision first, and only afterward asks whether to narrow the two settings to managed values, as it does under `allowManagedHooksOnly`. So start troubleshooting with folder trust and the managed `disableAllHooks` value.